Identifying the organization in a Claude Compliance API Organizations URL involves a path parameter whose name depends on the endpoint. Requests for an organization's effective settings or its security posture are written this way:

```
GET /v1/compliance/organizations/{organization_id}/settings
GET /v1/compliance/organizations/{organization_id}/security_posture
```

Those two use `{organization_id}`. Requests for users, for members' personal preferences (`user_preferences`, which is in beta) and for Compliance Roles name the parameter `{org_uuid}` instead, as in:

```
GET /v1/compliance/organizations/{org_uuid}/roles
```